Key Growth Drivers is a level 2 heading in the Financial Analysis pages of the report assembled by the initiating-coverage skill, from the equity-research vertical plugin in Anthropic's financial-services repository. Phase C of Task 5 (Report Assembly) tells Claude to write 800-1,200 new words there. The text covers 3-5 key drivers, each with specific quantified opportunities, includes timelines and milestones, and references specific data from the Excel financial model built in Task 2.